**QA wants to roll back our user profile launch because in-flight conversations misbehaved. Bug or expected?**

Expected, if these are `passthrough` user profiles, the type for companies that buy Claude API access from you. When you first send an end customer's `uprof_` ID, conversations already in progress switch from no ID to that ID. Three things can follow:

- The API can drop earlier thinking blocks, and Claude answers without that reasoning.
- Token counts can leave those blocks out.
- Continuing a message thread returns `404`, and the SDK thread helper replays the conversation in a new thread.

None of these is a reason to withhold the ID, so keep sending it. Rolling back would be another switch, from the ID to none, with the same effects.